The credit token behind fallback credit is not issued for a Claude batch refusal, meaning a batch result whose stop reason is `refusal`. As a result, resending that request to another model earns no fallback credit. If the request uses a prompt cache, the retry is charged for writing that cache again.